**Azure-hosted Foundry: the adaptive thinking lineup**

The Azure-hosted option of Microsoft Foundry provides adaptive thinking through the Messages API on these models:

1. Claude Opus 5.5
2. Claude Opus 5
3. Claude Opus 4.8
4. Claude Sonnet 5.6
5. Claude Sonnet 5.5
6. Claude Sonnet 5
7. Claude Haiku 5.5

With adaptive thinking, each of them weighs how complex a request is and decides whether to reason before answering. A response may therefore arrive with or without thinking blocks, and calling code has to handle both cases.